Conserving resources is the reason external contributors to Claude Cookbooks receive only limited API testing when automated checks run on their work. Of the checks listed for that pipeline, the test that executes notebooks is the one marked for maintainers. These conditions apply to the GitHub Actions workflows of anthropics/claude-cookbooks and are documented in that repository's CONTRIBUTING.md.